# How to Start Using and Contributing to the Claude Cookbooks

These steps cover a developer's first use of the Claude Cookbooks (GitHub repository anthropics/claude-cookbooks) and a first contribution to them.

**Step 1: Obtain a Claude API key.** The examples are most useful with one, and the README lists it as a prerequisite.

**Step 2: Take the fundamentals course if the API is new to you.** The README's recommended starting point for newcomers is the Claude API Fundamentals course. Find it in the `anthropic_api_fundamentals` folder of the anthropics/courses repository on GitHub.

**Step 3: Read the examples, then adapt them.** Most of the code is Python. If you work in another language, carry the concepts over; they apply to any programming language that supports interaction with the Claude API.

**Step 4: Consult the AWS resources if you build on AWS.** Two are listed as additional resources. Anthropic on AWS, in the aws-samples/anthropic-on-aws repository, holds examples and solutions for using Claude on AWS infrastructure. AWS Samples is a collection of code samples from AWS that can be adapted for use with Claude, with the caveat that some may require modification to work optimally with Claude.

**Step 5: Check existing work before contributing.** Review the existing issues and pull requests first so that your effort does not duplicate someone else's.

**Step 6: Contribute.** The project welcomes input from the developer community, whether that means submitting an idea, fixing a typo, adding a new guide or improving an existing one. Ideas for new examples or guides belong on the issues page.